Mei administers cloud infrastructure for a retailer that reaches Claude through Claude Platform on AWS. A teammate passed her a snippet for removing an old vault, but it points at `api.anthropic.com`, which is not the address her company's setup uses.

She needs the AWS form of Delete a Vault, a beta endpoint. The `DELETE` request goes to a host that includes her AWS region, carries the version and beta headers plus `anthropic-workspace-id`, and is signed with AWS SigV4, the AWS request-signing scheme:

```bash
curl https://aws-external-anthropic.$AWS_REGION.api.aws/v1/vaults/$VAULT_ID \
    -X DELETE \
    -H 'anthropic-version: 2026-10-21' \
    -H 'anthropic-beta: managed-agents-2026-04-01' \
    --aws-sigv4 "aws:amz:$AWS_REGION:aws-external-anthropic" \
    --user "$AWS_ACCESS_KEY_ID:$AWS_SECRET_ACCESS_KEY" \
    -H "x-amz-security-token: $AWS_SESSION_TOKEN" \
    -H "anthropic-workspace-id: $ANTHROPIC_AWS_WORKSPACE_ID"
```

The path after the host is still `/v1/vaults/` followed by the vault's `vlt_...` ID. Mei supplies her workspace ID through `ANTHROPIC_AWS_WORKSPACE_ID`, which fills the header on the last line.